Authors can develop a Model Context Protocol proposal in any month of the year, but Core Maintainer review happens in a scheduled window, whatever type the proposal is. Every such proposal, called a SEP, also has a sponsor, which is either a Working Group or the Core Maintainer group. These rules on sponsorship and review timing are set out in SEP-3398, "Release Cycle Updates," accepted 2026-10-14.